**Agent SDK plan mode and its two-session replacement**

The Claude Agent SDK's plan mode maps to a pair of sessions in Claude Managed Agents (beta). The first session does planning only. The second session runs the plan. A session is created with `client.beta.sessions.create()` in Python, or with `POST /v1/sessions`, so your client makes that call once for each stage. This sequencing is client work, because the SDK that used to handle it automatically is no longer running the loop.